Marisol runs a small proteomics group and has picked up AI tips from hallway conversations and scattered videos. She wants something organized, and she needs to know the time cost before she blocks out her calendar.

AI Fluency for Scientists (beta), a course on Claude Academy, fits that need. It is a structured program that teaches how to approach work in an AI-fluent way. The course has 40 lessons and takes about 3 hours in total. Each lesson runs 2 to 7 minutes, so Marisol can spread them across short gaps in her week.

She should keep two conditions in mind. The course is labeled beta, and it offers no completion badge, so finishing all 40 lessons will not earn her a badge to display.